When did Anthropic try to send this request? For a Claude Managed Agents webhook, the payload does not answer that. Its `created_at` field dates the event, such as a session going idle, so a log column labeled "delivery time" would be wrong if filled from it. The time of the attempt travels in an HTTP header instead, `webhook-timestamp`, which is present on each delivery. A Flask handler in Python can log it next to the event identifier:

```python
print(request.headers["webhook-id"], request.headers["webhook-timestamp"])
```